**Why Claude Desktop replaced a gateway's custom message**

An LLM gateway blocks a user at a spend limit, yet Claude Desktop displays a card or text of its own and not the message that the gateway wrote. One cause is the wording. The app scans errors for certain phrases, among them "budget exceeded", "out of usage", "credit balance is too low", "usage limit", "hit your limit" and "hit your monthly limit". Keeping such phrases out of the gateway's `error.message` avoids this substitution.